**Resuming a countdown at 83,000 in the Python SDK**

To continue a 128,000-token allowance after your code has summarized away messages worth 45,000 tokens, track that figure yourself and send the difference. Here `messages` holds the compacted history:

```python
tokens_spent_so_far = 45000

with client.beta.messages.stream(
    model="claude-opus-5-6",
    max_tokens=128000,
    output_config={
        "effort": "high",
        "task_budget": {
            "type": "tokens",
            "total": 128000,
            "remaining": 128000 - tokens_spent_so_far,
        },
    },
    messages=messages,
    betas=["task-budgets-2026-03-13"],
) as stream:
    response = stream.get_final_message()
```

The difference goes in `task_budget.remaining`, part of the task budgets beta on the Claude API, while `total` keeps its original value.